Eligible, with restrictions for Covered Models: that is how Claude Platform classifies its feature for extracting text, analyzing charts, and understanding visual content in PDFs with respect to data retention. The exception means the eligibility is not unconditional across every model. The classification in question is the zero data retention (ZDR) eligibility of PDF support.